# Troubleshooting: git in the Claude Code sandbox with the read block on

These entries apply when sandboxing is on and `permissions.blockReadsOutsideWorkingDirectories` (Claude Code v2.1.257 or later) is `true`. In that state sandboxed commands can't read your home directory, so Claude Code re-opens a specific set of global git files to them.

**Which files should git still see?** The set is `~/.gitconfig`; the files `config`, `ignore`, and `attributes` in `$XDG_CONFIG_HOME/git`, a location that defaults to `~/.config/git`; and whatever your global configuration points to with `[include]`, `[includeIf]`, `core.excludesFile`, or `core.attributesFile`. The purpose is for `git` to keep your identity and settings.

**Settings from an included file are missing.** Check where the file that does the naming is stored. Claude Code evaluates every file on its own, and when one sits somewhere a sandboxed command can write, whether directly or by way of a symlink, the files it names aren't re-opened.

**Git ignores a symlinked config on Linux or WSL2.** On those two platforms, a configuration file that is a symlink can remain unreadable at its own path. `git` then proceeds without that file.

**Stored credentials aren't available.** This is expected. Both `~/.git-credentials` and `$XDG_CONFIG_HOME/git/credentials` are left out of the re-open and stay blocked.

**A token in a config file is readable from the sandbox.** A re-opened file can contain a secret, for instance an `http.extraHeader` token. Put that file's path in `sandbox.filesystem.denyRead`. Any `denyRead` entry covering a file wins over the re-open, in every case.